An indie game developer keeps a text file of tokens and pastes them into chats whenever Claude needs one on her machine. She would rather enter them once in Claude Desktop's Code tab.

The local environment editor, opened from the gear icon on her own computer's entry in the environment selector when that icon is available, handles this. She enters one `KEY=value` pair per line:

```text
ASSET_SERVER_TOKEN=abc123
BUILD_CHANNEL=nightly
```

Then she clicks **Save changes**. Desktop stores the variables encrypted on her machine.

Local sessions, which run on her own computer, get the variables, with one exception: a value that Desktop sets itself, such as `API_TIMEOUT_MS`, can replace hers. Dev servers get the saved variables only after she restarts Desktop, so a preview of the game's web build needs a restart before it has the token.